`backend-verify.cjs` is the script that the agent in Anthropic's archived riv2025-long-horizon-coding-agent-demo runs to verify a backend test. It writes a result file, `screenshots/test-id-result.txt`, and a console log, `screenshots/test-id-console.txt`. The result file has to contain both of these strings:

```
VERIFIED_BY: backend-verify.cjs
RESULT: PASS
```

The agent must `Read` both files before it is allowed to mark the test as passing in `tests.json`, the file that tracks test status.